**Q: My dispatcher starts a container for every item the self-hosted Managed Agents poller yields. Anything I should filter first?**

Yes. The Claude Managed Agents work queue can hand out items that aren't sessions, so code that dispatches containers itself should skip anything whose `work.data.type` isn't `"session"`. In Python, with `launch` standing for your own function:

```python
async for work in client.beta.environments.work.poller(
    environment_id=environment_id,
    environment_key=environment_key,
    auto_stop=False,
):
    if work.data.type != "session":
        continue
    launch(work)
```

The filter is unnecessary when the loop passes each claimed item straight to the SDK worker's `handle_item`, because that method performs the same check internally.